Members of an amateur astronomy club keep emailing Yusuf with questions that the telescope handbook already answers. He has started a small bot on the first-party Claude API and numbers the handbook's sentences by hand so that replies can refer to them.

Citations replace that numbering. The feature returns the exact passages that support each claim, and on the Claude API its status is Available in the Messages API for all models. Yusuf sends the handbook as a plain text `document` block using the Python SDK:

```python
client = anthropic.Anthropic()

response = client.messages.create(
    model="claude-opus-5-6",
    max_tokens=1024,
    messages=[
        {
            "role": "user",
            "content": [
                {
                    "type": "document",
                    "source": {
                        "type": "text",
                        "media_type": "text/plain",
                        "data": "Let the mirror cool for an hour. Cap the tube after use.",
                    },
                    "title": "Telescope handbook",
                    "citations": {"enabled": True},
                },
                {"type": "text", "text": "How long should the mirror cool?"},
            ],
        }
    ],
)
```

A `char_location` citation in the response gives `start_char_index`, `end_char_index` and `cited_text`, and `cited_text` does not count toward output tokens.